**Quick one: my self-hosted Claude Managed Agents worker ends up holding conversation text and tool results. Who cleans that up?**

You do. With a self-hosted environment in Claude Managed Agents (beta), conversation content and tool outputs flow through your worker and remain in your environment. Keeping, redacting or deleting that data is your responsibility, governed by your own policies.

Anthropic can't do it for you, because after session content is delivered it has no view of what the worker does with it. From the moment the content reaches your worker, it sits outside Anthropic's data lifecycle controls.